**"Let Claude interview you": the key takeaway**

"Let Claude interview you" is lesson 13 of AI Fluency for Scientists, a beta Claude Academy course, and takes 7 minutes. Its takeaway is that you do not have to guess what context Claude needs. When a task depends on knowledge held in your head, ask Claude to interview you and to write the answers down. The questions draw out what Claude needs to know about your work.